Anyone able to create SandboxClaims in a Kubernetes namespace can also label them, so the labels that mark a CMA session's handle (its SandboxClaim, or on the direct path its Sandbox) are no more reliable than that namespace's writers. This matters because reuse depends on them: a handle that already exists is taken up again only with both labels present for the session, and its Sandbox returns to running if suspended. New handles get both labels and no volume-deleting lifetime. The labels are `anthropic.com/session-id` and `app.kubernetes.io/managed-by: cma-dispatcher`, written by `cma-dispatcher` from anthropics/anthropic-cli.